**Why sign-in to a Claude Enterprise workspace can fail after migration**

Someone whose personal Claude account closed because their employer claimed the company email domain for Claude Enterprise may enter a work email at claude.ai and be unable to get in. One possible cause is that the person was never set up in the company's identity provider, or IdP. Access to the Enterprise workspace after migration runs through the organization's single sign-on (SSO), so anyone missing from the IdP can't sign in. The company's IT admin is the person to contact for help.